An internal communications specialist at a retail chain is drafting the all-staff note about the company's move to a new kind of Claude seat. His draft says that employees have nothing to do. He asks the IT team whether that line is accurate.

It needs one correction. When Anthropic migrates a Claude Enterprise organization from Standard and Premium seats to the single Claude Enterprise seat, everyone should log out and log back in after the migration is complete. Doing so refreshes the experience and makes sure that legacy settings are not cached. The advice covers all employees: the Primary Owner, Owners and Users alike.

His note can tell staff to wait until the migration has finished, then sign out of Claude and sign in again. It should also warn them that Claude may be unavailable during the transition itself.